**Limiting a Claude Tag credential to certain URL paths**

Listing a host may give a credential more reach than an admin wants. Claude Tag's custom connector form can confine the credential to chosen URL paths under that host, through the field named **Path prefixes**. Most hosts can leave it empty, but a connector for `api.atlassian.com` must fill it in. With the MCP Connector credential type, the field is hidden whenever the selected provider fixes its own hosts and paths, and it appears for providers that don't.